Devraj spends his day in an SSH session, poking at unfamiliar MCP servers from the command line. He once had a program print raw escape sequences that scrambled his screen, and since then he has piped untrusted output through a small script that strips control characters.

With MCP Inspector v2 the Inspector handles this itself. Its terminal front ends are the CLI, the TUI (the terminal interface) and mcpdo, the command that keeps connections open between calls through a background daemon. All three show control characters as visible escapes. This applies to anything a server sends: names, descriptions, results, resources and error messages.

As a result, a server cannot drive Devraj's terminal with escape sequences. If one hides such a sequence in a tool description, he sees it spelled out on screen, which also shows him what the server tried to send.